Before letting Claude Code see a folder of shared style guides next to her documentation repository, Odile, a technical writer, wants to know whether opening it up also lets Claude rewrite those guides freely.

A folder added with `--add-dir`, `/add-dir`, or the `additionalDirectories` setting is an additional directory, and its files follow the same permission rules as the original working directory where Claude Code was started. Reading becomes prompt-free, apart from the check Claude Code applies to network paths. Editing is governed by the current permission mode, the setting that determines which actions ask for approval. In Manual mode, for instance, file modifications ask for approval, except for files such as Claude Code's own plan and auto memory files. Odile's style guides get that same treatment, so an edit to them in Manual mode prompts her first.